# Worked example: a finance credential for one Claude Tag channel

An admin wants Claude Tag, which is Claude working in Slack, to use a finance system's service-account credential in `#finance-close` and in no other channel.

**Choosing the route.** Two options keep the credential out of other channels from the outset. One is a bundle (a group of access applied together) with only `#finance-close` in its **Where it applies** list. The admin picks the other and adds it from the channel's page:

1. Under **Claude's access**, click **Add**, then select **Connector**.
2. On the dialog's **Connectors** tab, select the service under **Connect new**.
3. Click **Continue** and enter the credential in the connect form.

The credential now belongs to `#finance-close` alone, and the admin applies it nowhere broader.

**Checking visibility.** Channel-level access is as wide as the channel's membership. Were `#finance-close` public, the access would reach anyone who joins, and it could carry over to public code channels started from it, which are Slack channels dedicated to one piece of work. The admin keeps the channel private.

**Confirming.** The last step is to read the channel's **Claude's access** table, which lists the access that reaches it.

**A follow-up question.** A teammate asks whether finance talk in the public `#finance-questions` channel is now walled off too. It isn't, because isolating a credential doesn't isolate what Claude knows. Sessions in every channel of the workspace read the workspace notes that Claude saves from a public channel. Claude can also find public-channel messages by keyword search without being added to the channel, the same way any workspace member can.